A platform engineer, Tomasz, has always typed API keys into the MCP Inspector's browser interface because he trusts how it stores them. Now he wants to save servers from a terminal, and he wonders whether keys given on the command line get handled differently.

They are handled the same way. The MCP Inspector CLI methods `servers/add`, `servers/edit`, and `servers/remove` run through the same code as the web client's server list. As a result, `env` values and client secrets end up in the Inspector's secret store exactly as they would if entered in the UI.

```bash
mcp-inspector --cli node build/index.js -e API_KEY=secret --method servers/add --server my-server
```

One exception applies. If the secret store is in-memory, the CLI refuses a write that supplies `-e` values, and also a `--rename`, because those secrets would vanish when the run exits.